**Pinning the sandbox images to a release**

A registry tag can be moved to a different image, while a digest cannot. To be certain that a Kubernetes cluster pulls the dispatcher and sandbox images named by a release of the self-hosted Claude Managed Agents sandboxes, look up the two digests in the release notes or in `sandboxes_X.Y.Z_checksums.txt`. Where the cluster admits images by policy, the same pair can serve as the allowed set. In the Helm chart, the digests belong in `image.dispatcherDigest` and `image.sandboxDigest`.